**Memo to finance: allocating costs for in-house Claude skills and plugins**

The allocation sheet assigns cost to departments from Claude Enterprise Analytics API data about the skills and plugins they built. Figures from November 20, 2026 onward need more care.

On that date the API adopted a new session rule for chats in Chat and Cowork unified: a session began when Claude first succeeded at a Bash command, a file creation, or a file edit in the chat on a UTC day, and it ended with the day. For chats under this rule, the API did not get the names of some skills and plugins made by anyone other than Anthropic, and ours can be among them.

Three inputs to the sheet were exposed.

- **Get Skill Usage.** Spend for the affected skills could exclude those chats. `estimated_overage_spend` could come out lower, and `attributed_list_price` could be lower or `null`. A decline therefore does not prove that a skill was used less.
- **Get Plugin Usage.** Affected plugins could be reported with `third-party` as their `plugin_name`. A lookup keyed on our plugin's own name can miss that usage.
- **List User Activity.** `distinct_skills_used_count` could skip the affected skills, so adding it across the `chat` and `sessions` objects of `chat_cowork_unified_metrics` could give a smaller number. Skill and plugin use was recorded in `sessions` even when the day had no session.

We cannot use the API to separate affected chats from unaffected ones. The rule reached chats gradually, existing chats could change later than new ones, and the API did not expose the rule that a chat followed. I propose labeling these allocations as estimates and listing `third-party` usage on its own line.